A tuned sampling value does not carry over to the newer Sonnet and Haiku models. Suppose an application runs Claude Sonnet 4.6 with a custom `temperature` on Claude API version `2023-06-01`, where that model accepts it. Pointing the same request at Claude Sonnet 5, Claude Sonnet 5.5, Claude Sonnet 5.6 or Claude Haiku 5.5 gets it rejected, since these four refuse any value of `temperature`, `top_p` or `top_k` other than the default. Routing the value through `extra_body` in the `anthropic` Python SDK 1.x does not change what the model allows.